Every turn of a smart-home voice controller is supposed to end in a `set_light` call, so its developer forces Claude to use that tool. On Claude Sonnet 5.5 the forced request returns a 400.

Forcing is done with `tool_choice` of type `any` or `tool`, and both types are rejected on Claude Fable 5.2, Claude Mythos 5.2, Claude Fable 5.1, Claude Mythos 5.1, Claude Opus 5.6, Claude Opus 5.5, Claude Sonnet 5.6 and Claude Sonnet 5.5. The working pattern sets the choice to automatic and names the tool in the prompt, for example "Use `set_light` to carry out the request."

```json
{"tool_choice": {"type": "auto"}}
```

Adding `strict: true` to the tool gives schema-valid arguments. If the controller only needs data in a fixed shape, structured outputs are the other fix.